A site reliability engineer knows most of his company's stack well and wants help with just the message queue and the cache. He worries that a prompt generated from a map of the system would ask about everything. The concept-map template of the playground skill, in the Playground plugin of Anthropic's repository anthropics/claude-plugins-official, sets two limits on the prompt that a playground (a self-contained interactive HTML file) outputs. It tells Claude to include only the edges, meaning relationships, that the user drew. It also tells Claude to mention in the explanation request only the concepts that the user marked as fuzzy or unknown. If he marks the queue Fuzzy, the cache Unknown and the rest Know, the explanation request names those two, and the relationship list holds the edges he drew.